The support team at a bicycle retailer coordinates nearly everything in Slack. Their lead, Marisol, wants colleagues to be able to call on Claude in the place where they already talk, without switching to another app.

The feature for this is Claude Tag. Anthropic's Claude product overview describes it as a way to work with Claude directly in Slack: "Tag Claude and it gets things done." A teammate tags Claude in Slack, and Claude takes on the work.

Marisol needs to check one condition first, which is her company's plan. Claude Tag is available on Team and Enterprise plans. It is one of several ways Claude works inside other apps, alongside Claude in Chrome and Claude for Microsoft 365.